`resources` takes one entry per file, which is how a Claude Managed Agents (beta) session mounts several uploads at once. Each entry names a `file_id` from the Files API and can set its own `mount_path`. The ceiling is 500 files per session. This Python list mounts a configuration file and a source file:

```python
resources = [
    {"type": "file", "file_id": "file_def456", "mount_path": "/config.json"},
    {"type": "file", "file_id": "file_ghi789", "mount_path": "/src/main.py"},
]
```